The agent called `chronograph-budget-vs-actuals-variance` is the budget vs. actuals agent in Chronograph GP, a Claude plugin for private capital general partner teams. According to the plugin's marketplace listing, the agent compares portfolio company actuals to plan via the Scenario field in Chronograph company metrics, and it flags the companies that are off plan.